**What would a GitHub Actions issuer look like in the list?**

*We use GitHub Actions, and I'd like to check whether our Anthropic organization already has a federation issuer for it. What am I looking for in the Claude API output?*

Call List Federation Issuers, the beta endpoint `GET /v1/organizations/federation_issuers`, and check `name` and `issuer_url` on each entry in the `data` array. The endpoint's example response shows this very case:

```json
{
  "name": "github-actions",
  "issuer_url": "https://token.actions.githubusercontent.com"
}
```

Those are two fields of the example issuer, so look for an entry whose `issuer_url` is `https://token.actions.githubusercontent.com`. Archived issuers won't appear unless you pass `include_archived=true`. Authenticate with an OAuth access token that has the `org:admin` scope, since Admin API keys are not accepted.